**Is connector content always inline in the transcript?**

*I'd assumed anything passing through a connector would be readable right in the tool call and its result when I export a local session.*

There is an exception. When connector text is kept in a file, the Claude Compliance API doesn't return that text with the connector call. On the call side, `input` shows only a reference to the file. On the result side, a saved result shows only the file's path and a short preview. A search over those blocks therefore sees the reference, path, and preview, and misses the rest of the file's text. This describes transcripts from `GET /v1/compliance/apps/sessions/local/{session_id}/messages`, which covers sessions on users' machines in Claude Enterprise organizations.